An organization that is cloud-native and has a strong engineering team earns the highest marks, 5-6, on one measure of AI readiness. Running a hybrid cloud with basic DevOps earns 3-4 on the same measure, and relying on legacy systems with limited cloud earns 1-2. The measure is data infrastructure, one of the eight dimensions in the readiness matrix of Anthropic's Enterprise AI Transformation Guide.